A sales director at a mid-sized logistics company pays for Claude on a Team plan and has heard that her reps might be able to work with their customer records without leaving the chat. She wants to know whether this is a finished release and whether her plan qualifies.

The tool she has in mind is Salesforce in Claude, a plugin for Claude aimed at sales work. According to a claude.com changelog entry, Salesforce in Claude is now generally available, and the plans it is available on are Team and Enterprise. Her Team plan is therefore one of the two listed account types. To begin, her admin connects Salesforce for the organization, and each rep then adds the plugin from Customize > Plugins and signs in with their own Salesforce account.